**Turning off the Python sandbox in Claude's Office add-ins**

Claude for Excel, PowerPoint, Word, and Outlook can run Python in a sandbox located off the user's device, known as server-side code execution. An admin can remove that capability, after which attachments remain in the add-in and are read there. Claude still reads and edits the open document with code that runs in the add-in, and web search keeps working. The Claude for M365 setting is the `code_execution` slug in the `disabled_features` configuration key.